**Code review: a helper for budget-capped Claude Managed Agents sessions**

These Python functions were submitted to handle sessions that pause with `budget_reached`, the stop reason given when a session hits its spend cap. They use `anthropic>=0.121.0`, with `client = anthropic.Anthropic()` and `BETAS = ["managed-agents-2026-04-01"]`.

```python
def last_message(sid):
    events = list(client.beta.sessions.events.list(sid, limit=1000, betas=BETAS))
    return [ev for ev in events if ev.type == "agent.message"][-1]

def set_cap(sid, cents):
    client.beta.sessions.update(
        sid,
        budget={"type": "limit", "max_list_cost": {"currency": "USD", "amount": cents}},
        betas=BETAS,
    )
    # TODO: send a "continue" user message

def read_brief(sid):
    for ev in client.beta.sessions.events.list(sid, limit=1000, betas=BETAS):
        if (ev.type == "agent.tool_use" and ev.name == "write"
                and ev.input.get("file_path", "").endswith("brief.md")):
            return ev.input["content"]
```

**`last_message` crashes on a quiet agent.** The cap can fire in the middle of research, before any `agent.message` exists, and `[-1]` then fails on an empty list. One Claude Cookbook session paused after 11 tool calls without a message. Guard the lookup, and count `agent.tool_use` events to report progress.

**`set_cap` has an unhandled error.** If `cents` is at or below the consumed cost, the SDK raises `anthropic.BadRequestError`. It carries an `invalid_request_error` with the message "`budget.max_list_cost` must be greater than the session's consumed list cost". Catch it and report it.

**The TODO can be deleted.** After a valid raise, the session goes back to `running` and takes up the interrupted turn with no follow-up message.

**`read_brief` returns too early.** The match on `write`, `file_path` and `content` is right, but the agent may have revised the file. Keep the last matching write:

```python
def read_brief(sid):
    brief = ""
    for ev in client.beta.sessions.events.list(sid, limit=1000, betas=BETAS):
        if (ev.type == "agent.tool_use" and ev.name == "write"
                and ev.input.get("file_path", "").endswith("brief.md")):
            brief = ev.input["content"]
    return brief
```